**Components of a first Claude request on Amazon Bedrock**

A first API request to Claude on Amazon Bedrock is built from three components. The Bedrock Runtime client connects your code to the service. The model ID specifies which model to run. The user message contains the text you want to feed into the model. In Python with boto3, the three come together in one call, shown here with the inference profile ID for Claude Haiku 4.5 as the model ID:

```python
import boto3

client = boto3.client("bedrock-runtime", region_name="us-west-2")
model_id = "us.anthropic.claude-haiku-4-5-20251001-v1:0"
user_message = {"role": "user", "content": [{"text": "What's 1+1?"}]}

response = client.converse(modelId=model_id, messages=[user_message])
```